**`bill_to: "self"`: credential and eligibility**

`bill_to: "self"` in `billing_policy` makes your own organization pay for a Claude API request, which lets you serve a customer whose linked billing request was refused (Claude Platform OAuth, beta).

```json
"billing_policy": { "bill_to": "self" }
```

Authenticate the resent request as your operator service account, not with a customer's access token. Requests that send `billing_policy` need the beta header `user-profiles-billing-2026-10-01`. An organization that Anthropic has limited to billing customers can't pay for requests itself, so the option is closed to it.